Aisha freelances for five clients, each with a separate repository. Whichever project she opens, she wants Claude Code to write commits in her style and explain code the way she likes. So far she has copied the same notes from one project folder to the next.

A personal skill in Claude Code fits this case. Skills are folders of instructions, each with a `SKILL.md` file, that Claude discovers and applies to matching tasks. Personal ones are stored under her home directory in `~/.claude/skills`, and they follow her across all of her projects. That location suits individual preferences: a commit message style, a documentation format, or a favored way of having code explained. Aisha saves one skill per preference there and stops carrying copies between client repositories.